Eight skills divide the work of a job search in one Claude marketplace plugin. Setup belongs to job-search-setup, scanning for roles to find-jobs, scoring a posting to evaluate-role, and logging applications to application-tracker. People who can help are handled by contacts, interview preparation by interview-guide-engine, reminders by job-search-automation, and resume and LinkedIn text by your-materials. Together these eight make up Recruiter BFF.